Does it matter whether a Google Cloud deployment of Claude is Anthropic managed or Google managed when the application needs responses that follow a JSON schema? For the status of the feature it does not: both variants of Claude Models on Google Cloud carry it as stable. The same is true for an application that uses Claude through Microsoft Foundry. The feature that provides these schema-following responses is structured outputs.